The include-everything approach is the simple alternative to Retrieval Augmented Generation (RAG), the technique of sending Claude only relevant pieces of a document. It extracts all the text from the document and places it in a single prompt to Claude. For a financial report, the prompt carries an instruction and wraps the full text in `financial_document` tags:

```
Answer the user's question about the financial document.

<financial_document>
(entire text of the report)
</financial_document>
```

The method is straightforward, but it has serious limitations in token limits, cost, speed and effectiveness when the document is very long.